**The Claude SDK refuses a long non-streaming request**

After raising the output limit to make room for thinking, a developer finds that the Claude SDK won't accept the request. SDKs can turn down non-streaming calls that might take more than 10 minutes, and the point at which that happens depends on which SDK is in use. Switching to streaming resolves it, and the SDK provides a helper that gathers the stream into the final message. The parameter that triggered the refusal is `max_tokens`.